An admin credential can remain on disk after Claude Platform Admin API work is over. Returning to an earlier `ant` CLI profile, with `ant profile activate default` for instance, changes which profile is active but doesn't remove what the admin profile stored. That stored credential can be kept for the next admin session. If it won't be needed, delete it and revoke its tokens on the server by passing the profile's name, such as `admin`, to `ant auth logout --profile`.